**Is there a dashboard that shows how close we run to our Claude API rate limits?**

*We're planning a launch and I'd like to see our headroom before asking for more capacity. Do I have to build my own logging for that?*

The Claude Console already has this view. Open the **Usage** page at platform.claude.com/spending/api-usage. Alongside its token charts and request charts, it provides two separate charts devoted to rate limits, and these plot several metrics for a given limit, for example for each model.

Those two charts serve four purposes: showing how much room you have to grow, identifying when you might be hitting peak use, working out which rate limits to request, and learning how to improve your caching rates. For launch planning, the headroom and peak views bear most directly on your request.